Priya's platform team routes Claude traffic through an in-house LLM gateway and wants company machines to accept that host and no other. She deploys this in Claude Code's managed settings (v2.1.285 or later):

```json
{
  "allowedProviders": ["customEndpoint"]
}
```

Listing `"customEndpoint"`, which covers the Anthropic API or a cloud provider's API sent to another host, isn't enough by itself. These sessions need a pin, meaning the endpoint variable's value set in a managed `env` block. Priya pins the variable that names the host, here `ANTHROPIC_BASE_URL`, and Claude Code admits a session only for that exact value.

A gateway sign-in's URL needs a pin as well, and it has a second way to get one: the `forceLoginGatewayUrl` value in the machine's own managed settings also counts as the pin.